**I'm new to the Corporate Legal plugin and keep seeing "cold-start interview". What is that, and is there a version for a specific deal?**

The cold-start-interview component of the Corporate Legal plugin, listed in the Claude marketplace, works in two ways. It can run a house cold-start interview, which the listing describes as "request list + prior memo". For context specific to one deal, there is a flag:

```
--new-deal
```

The listing also describes the interview as modular. It identifies which practice areas apply, and the areas named include M&A, Board & Secretary, Public Company and Entity Management.